**Code review: fetching batch results on Claude Platform on AWS**

A teammate submitted this command to retrieve the `.jsonl` results of a Message Batch (a group of requests handled by the Message Batches API) on Claude Platform on AWS:

```bash
curl https://aws-external-anthropic.$AWS_REGION.api.aws/v1/messages/batches/$MESSAGE_BATCH_ID/results \
    -H 'anthropic-version: 2026-10-21' \
    -H "Authorization: Bearer $ANTHROPIC_API_KEY"
```

**Host and version header: keep.** The host `aws-external-anthropic.$AWS_REGION.api.aws`, the path and `anthropic-version: 2026-10-21` all match the documented AWS request.

**Authentication: change.** The bearer header was copied from the `api.anthropic.com` version of the command. The documented example for Claude Platform on AWS signs the request with AWS SigV4, AWS's request-signing scheme, instead. It passes `--aws-sigv4` with the service name `aws-external-anthropic`, gives curl the access key ID and secret access key through `--user`, and puts the session token in the `x-amz-security-token` header.

**Workspace: add.** The draft never names a workspace. The AWS example identifies it with the `anthropic-workspace-id` header. Note for anyone who also maintains the Google Cloud (Anthropic managed) script: that platform's example places the project and workspace in the URL path, so the two scripts differ here.

Suggested replacement:

```bash
curl https://aws-external-anthropic.$AWS_REGION.api.aws/v1/messages/batches/$MESSAGE_BATCH_ID/results \
    -H 'anthropic-version: 2026-10-21' \
    --aws-sigv4 "aws:amz:$AWS_REGION:aws-external-anthropic" \
    --user "$AWS_ACCESS_KEY_ID:$AWS_SECRET_ACCESS_KEY" \
    -H "x-amz-security-token: $AWS_SESSION_TOKEN" \
    -H "anthropic-workspace-id: $ANTHROPIC_AWS_WORKSPACE_ID"
```

`$AWS_REGION` now appears twice, once in the host and once in the signing string.